Two new internal servers at a craft brewery's wholesale portal both use HTTPS. The order server's certificate comes from a public certificate authority (CA), while the keg-tracking server's comes from a CA that the warehouse team runs. The developer needs Claude to reach both.

Each server gets an `https://` route on the company's MCP (Model Context Protocol) tunnel in Claude Enterprise, and the CA decides which proxy setting applies. For a public CA, or one that was added to the proxy's image, set `upstream.tls.include_system_cas` to `true`. That covers the order server:

```yaml
upstream:
  tls:
    include_system_cas: true
```

For any other private CA, set `upstream.tls.ca_file` to a bundle that holds this CA, mounted in the proxy's container. The warehouse CA isn't in the image, so it goes in the bundle. Any CA that's already in the bundle stays, since all routes share the proxy settings.